Google Cloud and Microsoft Foundry each come in two forms, and for task budgets the pairs behave differently. Task budgets are a Messages API beta giving Claude an advisory token total for an agentic loop. Claude Models on Google Cloud lists identical models whether Anthropic managed or Google managed. Foundry hosted on Azure lacks eight models that Foundry hosted on Anthropic has:

- Claude Fable 5.2, Claude Fable 5.1, Claude Fable 5
- Claude Mythos 5.2, Claude Mythos 5.1, Claude Mythos 5
- Claude Opus 5.6, Claude Opus 4.7